Every new feature request lands on a product designer's desk, and she worries that an app serving people with very different illnesses will end up cluttered for all of them. Marshall Gould, co-founder and CEO of Juno, described the same tension: "The more that you do, the less useful the app becomes." Juno is an AI health assistant for chronic illness whose voice and text agents run on Claude. Because a generalist app can only stretch so far, Juno is moving toward generative UI, an interface that reshapes itself per condition. Anthropic's case study of Juno gives two examples: a period-tracking section for endometriosis, and live blood pressure tied to energy for POTS. This is described as a direction Juno is heading in rather than a finished feature.